An application that uses Claude Sonnet 4.6 without up-front reasoning on Amazon Bedrock (bedrock-runtime) won't find that model listed for the feature on Amazon Bedrock, and the same goes for Claude Opus 4.6 and Opus 4.5. The models that Amazon Bedrock does list are Haiku 4.5, Sonnet 5, Opus 4.7 and Opus 4.8, along with Sonnet 5.5, Haiku 5.5 and Opus 5 when effort is no higher than `high`. These entries cover turning off thinking in the Messages API.